**Q: I'm new to this plugin and short on time. Does everyone sit through every part of the ip-legal setup interview?**

Only people who answer "all" when asked which IP areas they work in. The `cold-start-interview` skill of the ip-legal plugin, found in Anthropic's claude-for-legal repository, has Claude record your practice areas in the `## IP practice profile` section of the practice profile and then calibrate the rest of the interview to them. Playbook questions in areas you don't practice are skipped. An open-source-only user, for instance, is not walked through trademark playbook questions. If you do pick "all," Claude runs every part of the interview.